**Q: I assumed the Compliance API just truncates big messages in local session transcripts. Why am I getting an empty one marked `oversize`?**

Truncation happens per content block, but there is also a limit on the whole message. On GET `/v1/compliance/apps/sessions/local/{local_session_id}/messages`, individual blocks (text, tool-use input, tool results) can be shortened and flagged with `truncated: true`. If the message still exceeds the server's per-message size bound even after that per-block truncation, the endpoint does not return its content. The message comes back with an empty `content`, `provenance.type` set to `content_unavailable`, and `reason` set to `oversize`. A `truncated: true` block gives you shortened content, whereas an `oversize` message gives you none.